**Q: Surely the priciest Claude models know the most recent stuff? I figured Mythos 5.2 would be the most up to date.**

Price doesn't track recency in this lineup. The figure to compare is the reliable knowledge cutoff, the date through which a model's knowledge is most extensive and reliable. Claude Opus 5.6 and Claude Sonnet 5.6 reach October 2026. Claude Fable 5.2, Claude Mythos 5.2 and Claude Haiku 5.5 reach June 2026. So Mythos 5.2 and Fable 5.2, at $8 / $40 per million input / output tokens, have an earlier cutoff than Opus 5.6 at $4 / $20 or Sonnet 5.6 at $2 / $10, by about four months.